**Why does Anthropic toggle orchestration mode with messages inside the conversation instead of editing `system`?**

*Editing `system` seems like the obvious spot to me.*

Caching is the reason. An orchestration mode is a session switch that makes delegating to parallel subagents the default. In Anthropic's Claude API example, it is turned on, refreshed and turned off with mid-conversation system messages, which are system messages placed partway through the conversation. The top-level `system` field never changes, so the cached prefix stays intact however often the mode flips. The technique has one condition: it works only on models and platforms that support mid-conversation system messages, so confirm support for yours before you design around it.